Known potential risks, known potential benefits, and an assessment of potential risks and benefits each get their own heading under 2.3 Risk/Benefit Assessment. That subsection comes after 2.1 Study Rationale and 2.2 Background, and the three together form the Introduction, numbered 2. Ahead of them, a synopsis (1.1), a schema (1.2) and a Schedule of Activities, or SoA (1.3), form the Protocol Summary, numbered 1. This is how the outline opens its numbered parts in the clinical-trial-protocol skill from Anthropic's anthropics/healthcare repository.